Lena maintains a weekly job that runs Claude Code under a sign-in to her company's organization, which manages Claude Code from the Enterprise Admin Console. Her method so far has been to wait for the job to fail and then fix it, since a job can't start Claude Code once that sign-in ends.

She has two ways to keep it running. One is to renew the sign-in about every three weeks, in the job's account:

```
claude auth login
```

The other is to stop depending on the sign-in. She signs out in that account:

```
claude auth logout
```

The job then runs without the sign-in, using a provider and managed settings on its computer. If her organization uses in-app Google, Workforce Identity, or Entra ID sign-in and she keeps the job signed in, the account also needs `/login` in Claude Code.